"Will Helm bring its own database, or do I ask the DBA for one?" The question comes from an engineer putting a public library's interlibrary-loan agent on the library's Kubernetes cluster.

She needs to ask the DBA. The release archive of self-hosted Claude Managed Agents holds two Helm charts that run the whole stack on the cluster, and the PostgreSQL database stays outside both. It has to be PostgreSQL 16 or later, and the cluster has to be able to reach it.

She doesn't have to create the tables by hand. The `cma-server` chart applies the database schema and runs two servers behind a Service in the namespace `cma-server`. The other chart, `cma-sandboxes`, runs a dispatcher and the sandbox pods, where the agent's shell and file tools execute, in the namespace `cma`.